**"was issued on a different platform": options?**

*Claude fallback credit beta. 400 on the retry after a failover.*

You have two. The credit token that a refusal returns belongs to the platform that issued it, and your retry presented it on another one, which produces this `invalid_request_error`:

```text
fallback_credit_token: was issued on a different platform
```

The first option is to send the retry on the platform that the token came from. For example, a token from a refusal on Microsoft Foundry is redeemed by a retry on Microsoft Foundry, within the token's 5 minutes. The second option is to stay where you are and remove the token from the request. Pick the second when the failover has to stand, and expect no fallback credit on that retry.